A maintenance planner knows how her technicians work: a ticket gets closed two weeks after the repair, or reopened when the fix fails. She worries that a nightly file will freeze each ticket as it looked on day one.

The maintenance export specification in Anthropic's Claude for Manufacturing plugin handles this with its window. Each file covers a rolling 90 days of `opened_at`, the time a work order was opened, so a work order reopened or closed late is picked up on the next export.

Late or corrected records are re-exported in full inside that window. The same ticket will therefore appear in many files, and one rule decides which version counts: the newest file wins on `work_order_id`, the maintenance system's own ID for the ticket. A correction her team enters today, on a ticket opened within the window, replaces the older version once the next file lands.